The label **Not scanned** on the **Inventory** tab of a Claude Enterprise organization's settings marks plugins from Anthropic and partner catalogs, and it appears while scanning is on. The organization's scan doesn't cover these plugins. MCP servers are a second exclusion, since the scan doesn't examine them. Both limits belong to skill and plugin security scanning, the feature that checks added skills and plugins for signs of misuse.